A user whose request has been blocked needs to know how to fix it, and an internal scanner code tells them nothing unless they belong to the team that defined it. For Claude Enterprise organizations, the only ones with Inference hooks, the AI security server that issues deny verdicts controls the wording users see. Plain guidance, for example naming the kind of content to take out, belongs in the `deny_reason` it sends back.